**`event: message` and `event: done` in the hosted agent's stream**

`event: message` marks one Claude Agent SDK message in the stream sent by the HTTP server of the Claude Cookbook notebook "Hosting your agent" (May 22, 2026, Python SDK). A `data:` line holding the message as JSON comes right after it. `event: done` closes the stream, and its `data:` line is empty. With the JSON shortened, the end of a response looks like this:

```
event: message
data: {"subtype": "success", ..., "type": "ResultMessage"}

event: done
data:
```